`planning-goals`, `memory-personalization` and `customer-care` are shopping flows in the anthropics/commerce-agents reference, each with its own tool list. `planning-goals` calls `search_products` and presents with `present_plan` and `present_guide`. `memory-personalization` calls `save_memory` and `recall_memories` over a `MemoryStore`, and it has no presentation tools. `customer-care` calls `get_orders`, `get_order_status` and `search_policies`, presenting with `present_order_status` and `present_guide`.